While sketching a network diagram, a platform engineer at an online retailer gets stuck on one arrow. She knows Claude Tag will use the company's custom gateway, but she doesn't know who opens the connection or where her server should look for proof of who is calling.

In a Claude Tag custom gateway connection, Anthropic calls the organization's registered endpoint directly. Each request carries a Claude Tag identity token, attached in the `Authorization` header as a bearer token. Her arrow therefore points from Anthropic to the gateway's registered address, and her server reads the token from that header on every request.

The sample code in anthropics/claude-tag-wif-gateway-sample shows the receiving side: `gateway/auth.py` handles bearer extraction and then verifies the token. That repository is unmaintained sample code, meant to be reviewed before production use.